A materials-science database vendor keeps a spreadsheet of tuned settings for each pipeline stage, recording how hard Claude should work. With upgrades coming, the plan is to swap model names and leave the spreadsheet alone.

Those values are levels of the effort parameter, and they don't carry over reliably between model versions. When moving from Claude Fable 5.1 to Claude Fable 5.2 or Claude Mythos 5.2, run an effort sweep instead: try the levels against your own evals and pick from the results.

Stages moving to Claude Opus 5.6 need retesting for two reasons. A given level doesn't produce the same amount of thinking as it did on Claude Opus 5.5. And the default, `medium`, is one level lower than on Claude Opus 5 and earlier Opus models, which affects any Messages API request that leaves `output_config.effort` unset.